The prefix check test exposes edits to earlier turns that remain after code has been reviewed for a move to Claude Opus 5.6. Such edits matter because the Claude API's prefix check fails a request when `system`, `tools` or messages before a resent thinking block have changed. Run the test on Claude Opus 5.6. Code that is still on Claude Opus 5.5 can start there, with a limit: that run covers neither progress updates (the `thinking` blocks holding text between tool calls) nor MCP tool lists.